**Context Loading hook pattern**

Context Loading is a pattern in the hook patterns reference of Anthropic's plugin-dev plugin for Claude Code. It loads project-specific context at session start through a command-type hook on the SessionStart event, with matcher "*". The command runs a script named load-context.sh, addressed through the `${CLAUDE_PLUGIN_ROOT}` variable. Its intended use is automatically detecting and configuring project-specific settings.

```json
{
  "SessionStart": [
    {
      "matcher": "*",
      "hooks": [
        {
          "type": "command",
          "command": "bash ${CLAUDE_PLUGIN_ROOT}/scripts/load-context.sh"
        }
      ]
    }
  ]
}
```